Running the sandbox oneself in Claude Managed Agents means taking on four responsibilities: custody of keys, control of egress, hardening, and trust boundaries. A team that accepts them selects the option by setting the config type to `self_hosted`:

```
config: {type: self_hosted}
```

Identifiers that the team then meets include `beta_agent_toolset`, `environments.work.poller(drain)`, the `run` and `handle_item` members of `EnvironmentWorker`, and `ANTHROPIC_ENVIRONMENT_KEY`.